Developers who want Zoom meetings to run inside a native Android app work with the Zoom Meeting SDK for Android, and the partner-built Zoom plugin for Claude has a skill for that job. It sits in Anthropic's `anthropics/knowledge-work-plugins` repository on GitHub, at the path `partner-built/zoom-plugin/skills/meeting-sdk/android/SKILL.md`. The opening instruction reads: "Use this skill when building Android apps with embedded Zoom meeting capabilities." The name given in its front matter is `zoom-meeting-sdk-android`.